**Comparing Inbound Correspondence Types in the Litigation Counsel Plugin**

Anthropic's anthropics/claude-for-legal repository includes the litigation-legal plugin, whose `inbound/` folder is the place for triaging and answering legal correspondence sent to the company. That covers demand letters received, subpoenas served on the company, regulator inquiries, preservation demands, and cease-and-desist letters directed at the company. The folder's workflow table lists three of these types, and they differ in command and output.

| Type | Command | Outputs |
|---|---|---|
| Demand letter received | `/litigation-legal:demand-received [path]` | triage.md + optional response draft |
| Subpoena served | `/litigation-legal:subpoena-triage [path]` | triage.md + objections memo |
| Regulator inquiry | future skill | none listed |

Both commands write `triage.md`, the analysis file for the item. They differ in the second output: the demand command may add a draft response, while the subpoena command produces an objections memo. Regulator inquiries have no triage command yet and are listed as a future skill.

The type of correspondence also shows in the slug, the name given to each item's folder. Slugs follow one convention, `[type]-[sender-short]-[yyyy-mm]`, meaning the kind of item, a shortened sender name, and the year and month. The README for `inbound/` gives four illustrative examples:

- `demand-rec-acme-2026-04` for a demand letter received
- `subpoena-smith-v-us-2026-04` for a third-party subpoena
- `regulator-ftc-inquiry-2026-04` for a regulator inquiry
- `preservation-vendor-2026-04` for a preservation letter received

A regulator inquiry therefore has an example slug with the `regulator` prefix even though the skill for triaging it is still to come.